**How many seconds of overlap do I get on the old refresh token after rotation? Signing in with Claude, not billing.**

Zero. For signing in with Claude (a Beta Service), each refresh response contains a new `refresh_token` that replaces the one you sent, and the old token stops working with no grace period. Store the new value as soon as the response arrives, and don't send the replaced one again, because that might also end your newest tokens. If you picked up other expectations from OAuth endpoints and parameters or from Refresh the OAuth tokens, set them aside here. The refresh rules in those guides cover billing connections only, and sign-in has its own rules that replace them.